# Extra MCP servers and memory for a subagent (Python Agent SDK)

A Python Agent SDK subagent sometimes needs an MCP server beyond the ones it inherits. The additional servers can be given by name or as inline dicts of the form `{name: config}`, listed in the optional `mcpServers` field of `AgentDefinition`; they are added to the inherited ones. Selecting user, project or local memory for the same agent is a separate choice, made with the optional `memory` field and the strings `"user"`, `"project"` or `"local"`.

```python
from claude_agent_sdk import AgentDefinition

agent = AgentDefinition(
    description="Investigates build failures",
    prompt="Find the cause of the failure.",
    memory="local",
    mcpServers=["build-server"],  # placeholder name
)
```